Future monthly invoices are reduced automatically for a research group that left a prepaid annual Claude Team term partway through in order to take the Claude Team plan for scientists discount. Each new monthly charge, such as $15 per user for Premium seats, draws down a balance on the workspace's billing account until nothing remains. That balance is the account credit created from the unused portion of the annual term.